How many trainers have started a plugin collection of their own? A fitness-club chain's analyst tries to answer by pulling everything from Claude Enterprise and guessing ownership from the names.

No guessing is needed. The Plugins API endpoint `GET /v1/organizations/plugin_marketplaces` returns the organization's marketplaces mixed with members' personal ones, and the `owner_type` filter separates them: `user` for personal, `organization` for company-owned.

```python
client = anthropic.Anthropic()

personal = client.organization.plugin_marketplaces.list(owner_type="user")

for marketplace in personal:
    print(f"{marketplace.id}: {marketplace.name}")
```

The list can also be filtered by `source`, whose values on a marketplace are `manual`, `github`, `gitlab` and `public_git`. Results are sorted by `created_at` descending, so the most recently created marketplace comes first. `limit` may be anything from 1 to 1,000. This Python call requires the `read:plugins` scope.